**Mixed batch: can only some requests be resumable?**

*My Claude Message Batch has short classification prompts plus a handful of long drafting jobs. I only care about continuing the long ones. Is there one batch-wide switch?*

The setting lives on each request. Resumable Messages (beta) is turned on inside a request's `params`, so add it to the drafting jobs and leave the classification prompts alone:

```json
"resumption": {"type": "enabled"}
```

The batch itself also needs the `resumption-2026-10-08` beta header when you create it. A request marked this way can pause before Claude finishes its turn, and you continue it in a later batch with its resumption token. Plan for one exception: an enabled request can still stop early with no token, so your result handler needs a branch for that case.